An engraving shop sells brass pet tags with room for 24 characters, and Claude drafts the inscription from what the owner types. The developer capped the field in the JSON schema, saw no error, and later found text too long for the tag.

```json
{ "type": "string", "maxLength": 24 }
```

Structured outputs on the Claude API, where you supply a JSON schema for Claude's output, can let a schema author down in two ways. Most unsupported features are refused with a 400 error that gives details. A few keywords pass silently and are never applied, and `minLength` and `maxLength` belong to that group. The limit therefore has to live in the shop's own code:

```python
if len(inscription) > 24:
    raise ValueError("inscription too long for tag")
```

Some rules and limits differ on Claude 5.5 and earlier models.